**Writing a test fixture for my failure parser. Can you show a realistic failed run for a scheduled agent?**

Here is a Claude Managed Agents (beta) deployment run, the record of one trigger attempt, that failed because its environment is archived:

```json
{
  "type": "deployment_run",
  "id": "drun_01abc124",
  "deployment_id": "depl_01xyz",
  "trigger_context": { "type": "schedule", "scheduled_at": "2026-05-09T00:00:00Z" },
  "session_id": null,
  "error": { "type": "environment_archived_error", "message": "environment `env_01abc` is archived" },
  "agent": { "type": "agent", "id": "agent_01ghi789", "version": 3 },
  "created_at": "2026-05-09T00:00:01Z"
}
```

Your parser should accept a null `session_id`, because no session was created. The reason is in `error.type`, with readable text in `error.message`. The other fields are still populated on failure: `id`, `deployment_id`, `created_at`, the `agent` with its `id` and `version`, and the `trigger_context` with the scheduled time.